`group:write:member`, `group:read:list_members`, `group:update:member` and `group:delete:member` are the granular OAuth scopes for adding, listing, updating and deleting Zoom group members. For group admins, `group:read:administrator` covers listing and `group:delete:administrator` covers deletion. The scopes reference in the partner-built Zoom plugin for Claude (anthropics/knowledge-work-plugins) lists all six with an `:admin` or `:master` suffix, as in `group:write:member:admin` and `group:write:member:master`.